A city library system hard-coded one identifier per branch channel into a config file. Months later, this Python call fails with `404` for the Eastside branch, although the Slack channel is alive:

```python
client = anthropic.Anthropic()

channel = client.beta.organization.claude_tag.slack_channels.retrieve(
    "slch_011CZkZmRt4vNq8sHbYw2KdX"
)
```

The ID may have changed. In the Claude Tag API (beta, Claude Enterprise organizations only), just two events change a `slch_` channel ID or `slws_` workspace ID. One is removal: the channel or workspace is removed and set up again. The other is replacement: someone sets a channel up again in claude.ai while read-only mode is off, which can replace its record. The old ID then returns `404`.

The config file should be keyed by Slack's own IDs. Filtering List Slack Channels by `slack_workspace_id` and `slack_channel_id` then returns the channel with its current `slch_` ID, if it's set up.